Data Access logs are the Cloud Audit Logs type that keeps a record of requests on most API routes of Claude Models on Google Cloud (Anthropic managed). Because they are off by default, you turn them on for the `claude.googleapis.com` service in your Google Cloud project's audit log settings. Select all of the Data Access log types when you do so, since different routes use different ones.